Ahead of an annual review, the lone private markets analyst at a corporate pension plan faces four jobs at once: projecting cashflows, pacing new commitments, checking underlying exposure and preparing for meetings with fund managers.

The Chronograph LP plugin for Claude has an agent that spans the whole list. `chronograph-lp-analyst` is an end-to-end portfolio analysis orchestrator for LPs, the limited partners who invest in private capital funds. It covers cashflow forecasting, commitment pacing, look-through exposure scans (underlying exposure aggregated across funds) and prep for meeting a GP, the fund manager.

All of this work comes from permissioned Chronograph data. The plugin also has a dedicated agent for each single job, such as `chronograph-cashflow-forecast`, but `chronograph-lp-analyst` is the one whose scope matches all four of his jobs.